Emeka manages a photo archive and wants Claude to remove many Cloud Storage objects in one request from Slack. One bucket is named `upload`.

His Google Cloud identity in Claude Tag's federated agent access has the default **Block requests that mint new credentials** setting on. Agent Proxy therefore refuses `POST` requests whose whole path is `/`, `/upload`, `/download`, or `/resumable` on a Google API host other than `BUCKET_NAME.storage.googleapis.com` (current behavior, may change).

Through a regional endpoint, the bucket name goes in the path:

```
POST https://storage.us-central1.rep.googleapis.com/BUCKET_NAME?delete
```

For a bucket named `upload`, `download`, or `resumable`, the request uses the bucket's own host:

```
POST https://upload.storage.googleapis.com/?delete
```

Emeka also confirms that the connection's **Allowed hosts** cover whichever host Claude uses.